**`sshHostCommands` in Claude Desktop**

An `sshHostCommands` entry lets users create a remote machine with an organization's command-line tool and connect to it from Claude Desktop. Desktop runs the command on the user's computer, saves an SSH connection to the host that the command prints, and connects. It never stops or deletes the machines. Each keeps running, and can keep costing money, until someone deletes it with the tool, and a machine remains even when Desktop didn't save its host. The feature needs the version and account listed in the settings reference, and its menu item is absent while local sessions are off.